**Claude Fable 5.2 gives us the answers we want, but our users are waiting on long outputs. Is there a way to pay for more speed, and does it work outside the Claude API?**

Fast mode does this. It launched on November 9, 2026 for Claude Fable 5.2 and Claude Mythos 5.2, and it delivers up to 2.5x faster output at premium pricing. Treat 2.5x as the ceiling, not a guarantee.

You can use it in Messages API requests on the Claude API, Claude Models on Google Cloud (Anthropic managed), Claude Models on Google Cloud (Google managed), and Microsoft Foundry, where it is a separate deployment. That list is shorter than the model's own: Claude Fable 5.2 also runs on Amazon Bedrock and Claude Platform on AWS, which aren't listed for fast mode.